**Experienced user here. `CLAUDE_CODE_MAX_RETRIES` is capped at 15, which is too low for my long unattended Claude Code jobs. Is there any way past it?**

There is, through `CLAUDE_CODE_RETRY_WATCHDOG`. Claude Code 2.1.199 (July 2, 2026) changed that variable to do two things. It raised the default retry count for non-capacity transient errors to 300, and it lifted the cap of 15 on `CLAUDE_CODE_MAX_RETRIES`.

Both effects were tied to `CLAUDE_CODE_RETRY_WATCHDOG`, so they were not a new default for every session. Note the scope of the number as well: the figure of 300 was given for transient errors that are not capacity errors. With the cap lifted, `CLAUDE_CODE_MAX_RETRIES` can be set above 15.